**The refusal came from a model other than the one requested**

A developer with fallback configured sends a request to `claude-opus-5-5` on the Claude API and gets a refusal that names a different model. That fits the case where the first model declined, fallback moved the request along, and the models after it declined as well. What comes back is the final model's refusal, not the first one's. The name of that final model is in the response's `model` field, which this Python snippet prints:

```python
if response.stop_reason == "refusal":
    print(response.model)
```